Kwame, a graduate student, uses a personal finance add-on with Claude and cannot recall which plan he is on. He also wants to see what other plans exist and how he would move up to one.

His add-on is Era Context, a plugin listed in the Claude marketplace, and its tool list includes three entries under the prefix billing:

```
billing__get_current_plan
billing__list_plans
billing__upgrade
```

Each name matches one part of Kwame's question. The plan he has now corresponds to `billing__get_current_plan`, the set of plans corresponds to `billing__list_plans`, and moving up corresponds to `billing__upgrade`. These three make up the whole billing group among Era Context's 24 listed tools. The other 21 fall under the accounts, connections, insights, knowledge and transactions prefixes, so the billing prefix is the one Kwame should look for.